**Q: A colleague told me that Anthropic arranged remote viewing for Code with Claude, so people nowhere near the host cities could still follow along. Did she get that right?**

She did. Anthropic announced that all three Code with Claude developer events would be livestreamed: San Francisco on May 6, London on May 19 and Tokyo on June 10. The livestream was meant to let people watch live from anywhere. Access required registration, and Anthropic said it would send registrants the details closer to the event. Registering for the livestream was a separate route from applying for one of the limited in-person seats.